Filling out an access request, a developer at a regional newspaper has to state which permissions two small programs need. One downloads claude.ai chats, uploaded files, projects and project attachments. The other removes them.

Both programs use the Compliance API, which offers these endpoints to Claude Enterprise organizations, and both authenticate with a Compliance Access Key (`sk-ant-api01-...`) created in claude.ai. Permissions on that key are called scopes. The downloader needs a single one, `read:compliance_user_data`, which covers retrieval. It can go without `delete:compliance_user_data`, because that scope is required only for the delete endpoints.

The removal program needs both. The delete endpoints require `delete:compliance_user_data` on top of `read:compliance_user_data`, so the request should list the two scopes together for that program. Neither scope is granted on an Admin API key (`sk-ant-admin01-...`).